**Five misconceptions about Claude's structured outputs**

Structured outputs on the Claude API covers JSON outputs and strict tool use (`strict: true` on a tool), both of which tie Claude's output to a JSON schema. These beliefs about the feature are mistaken.

**"Optional is the way to model data that may be missing."** Claude might leave out an optional property even though the input contains its value. Declare the property required and allow `null`.

**"A refusal will land in my HTTP error handler."** A safety refusal arrives with status 200 and `stop_reason: "refusal"`. You pay for the tokens generated, and the content might not match the schema, since the refusal message takes priority over schema constraints.

**"Every strict call that Claude begins shows up in the response."** After an early stop, a strict call that doesn't match its schema is dropped together with the calls behind it, and a streamed block for it can remain open. Run tools only on `stop_reason: "tool_use"`.

**"All tools should be strict."** Requests have complexity limits. With a large tool set, the first remedy for a complexity error is to keep strictness for tools where a violation does real damage and to trust Claude's natural adherence for simpler ones. Numerous strict tools can also be spread over separate requests or subagents.

**"Nothing at all is retained."** Zero data retention (ZDR) eligibility is qualified, and restrictions apply to Covered Models. Prompts and Claude's outputs are not stored, but the JSON schema is cached for up to 24 hours since last use. Strict tools share the grammar pipeline and the same terms.